**One research turn, in order: the Chat SDK × Claude Managed Agents quickstart**

This timeline follows a question through `managed-agents/chat-sdk`, the browser research analyst in anthropics/claude-quickstarts.

**Before the turn.** The agent has been provisioned a single time with `npm run setup`. The long-running Node server, built on Hono, was started with `npm run dev`, and the user has `http://localhost:3000` open, showing the chat and its sessions sidebar.

**The message arrives.** `useChat` sends it to `/api/chat`. Vercel's Chat SDK web adapter hands it to `onDirectMessage`, which passes it to the conversation's own Managed Agents session.

**Research begins.** The analyst, an Opus agent equipped with web search and fetch, works on the question. Its tool calls and thinking go through `TurnHooks.activity` to `/api/activity`, an SSE stream that the page displays as a live feed.

**The reply streams.** The session event stream is held open with `event_deltas` token previews, a setting that is always on. Every fragment is written back through `thread.post()` to the HTTP response still held from the original request. This step depends on `@anthropic-ai/sdk` ≥ 1.0, for `event_deltas` and `accumulateManagedAgentsEvent`, and on the streaming gate that applies per organization while the 2026-07-01 update rolls out.

**The turn closes.** A fenced `tools` message keeps the tool-call trace, which the page shows as a collapsible list. A Chat SDK JSX card titled "Brief ready" (`src/card.tsx`) follows, and the page styles its web fallback as a card.

**On replay.** The trace is re-derived from the event log by `toolsFence` in `src/brief.ts`.